A freelance web developer has a working application and a client who wants it to store data in SingleStore. The app reaches its database through an ORM, a library that maps code objects to database tables, and she isn't sure how to hook it up.

For this kind of question, the SingleStore plugin for Claude Code includes the `singlestore-integrations` skill. Its description reads: "Use when the user wants to connect an app, driver, ORM, framework, or tool to SingleStore, or asks how a specific connector works."

That wording covers two cases. The first is hers, wanting to connect an app and its ORM to SingleStore. The second would apply later if she asked how one specific connector works. The plugin is made by SingleStore and is listed in the Claude plugin marketplace.